**Removing someone from an RBAC group works, but my log line prints "group: undefined"**

Claude Admin API at version `2026-10-21`. I log `group_id` from the removal response. Is that response special?

**Answer:** It follows the same rename as the other member endpoints. Under `2026-10-21`, RBAC (role-based access control) responses stop returning the old field names, so read the new ones:

- Group members: `group_id` is now `rbac_group_id` when you list members, add a member, and in the response to removing one.
- Groups: `roles` is now `role_ids` on create, list, retrieve, and update.
- Roles: `name` is now `display_name` on list and retrieve.

Log `rbac_group_id`, then search your code for the other two old names, since those reads come back empty in the same way.